**Anthropic.Vertex 1.0.0 (2026-10-21)**

Version 1.0.0 of Anthropic.Vertex, the Anthropic C# SDK package for using Claude through Vertex AI, came out on 2026-10-21. It added support for the new API version 2026-10-21, whose name matches the release date. That addition was listed as a feature and was also marked as a breaking change.